A UI-only launch with no backend change can skip the security check for new attack surface, new data at rest and new access patterns. One with no data changes can skip the privacy check for new collection, purposes or sharing. Without customer-facing changes, there is no need to test for conflicts with promises in terms of service, service level agreements or marketing. These are categories 3 (security), 2 (privacy) and 1 (contractual commitments) of the default framework that Anthropic's product-legal launch-review skill, in claude-for-legal, applies when a team lacks its own.